A developer maintains an open-source chat widget that renders tool calls live. To mask the delay on long tool arguments, he shows a fake typing animation. He wants to replace it with real output and describe the feature accurately in the widget's reference table.

Fine-grained tool streaming supplies the real fragments: the API sends a tool's input as Claude generates it and skips buffering and JSON validation. He turns it on per user-defined tool by setting `eager_input_streaming` to `true` in a streaming Messages API request.

For the reference table, fine-grained tool streaming is eligible for HIPAA readiness, with a HIPAA status of Eligible on `/v1/messages`. Zero data retention is a separate item: it is also Eligible, with restrictions that apply to Covered Models. The widget should guard its parse, since unvalidated input can be partial or invalid.